`toolset_name` is an optional string (or null) in the Claude API's beta Messages endpoint (POST `/v1/messages`) that names a toolset family. A toolset member is a tool that belongs to such a family. On a `tool_use` block for a toolset member, `toolset_name` gives the family that the member belongs to. On a `tool_result` block, it gives the family of the paired `tool_use`. The value must be 1 to 64 characters long and match `^[a-zA-Z0-9_-]+$`.